**Change checklist: disabling a customer-managed key while a Compliance API export is scheduled**

This checklist is for Claude Enterprise organizations that use customer-managed encryption keys and export local sessions, meaning Claude conversations run on users' machines. Their transcripts are encrypted under the organization's key and, while the key is usable, come back as usual.

**Sort the export's calls by what they return.**

- `GET /v1/compliance/apps/sessions/local` lists metadata and keeps working without the key.
- `GET /v1/compliance/apps/sessions/local/{session_id}` retrieves one session's metadata and also keeps working.
- `GET /v1/compliance/apps/sessions/local/{session_id}/messages` returns the transcript. It answers 503 Service Unavailable for affected pages whenever the key cannot be used, whether it was disabled, was revoked, or cannot be reached.

All three calls need `read:compliance_user_data` on the Compliance Access Key.

**Check how the export labels failures.** During the outage the API never reports the affected messages as `not_captured`. The export should record those pages as unread rather than as missing from capture.

**Compare the outage with the retention period.** Local sessions are held by Anthropic for 6 years by default, or for the organization's custom conversation retention period when a finite one is set. HIPAA readiness shortens the period to 30 days. A short period leaves less room to postpone transcript reads. For comparison, remote sessions (those in the cloud) have no default period, and OpenTelemetry logs follow your own policies on your own infrastructure.

**Plan the catch-up.** Once the key is usable again, the backlog of messages calls counts against the shared Compliance API rate limit. The remote session endpoints carry a second request budget, which the three local endpoints are exempt from. Exceeding a limit returns 429 Too Many Requests.